**Fields of a `betaZodTool` definition**

`betaZodTool` defines a tool for the Claude TypeScript SDK's beta tool runner, which runs the tool call loop for you. It takes a `name`, a `description`, an `inputSchema` built with `z` from the Zod validation library (3.25.0 or later), and an async `run` function that does the work. In this weather tool, `run` wraps a hardcoded lookup:

```typescript
import { betaZodTool } from "@anthropic-ai/sdk/helpers/beta/zod";
import { z } from "zod";

const getWeather = (city) => `${city} today: 34F, snow flurries`;

const weatherTool = betaZodTool({
  name: "get_weather",
  description: "Get today's current weather for a city.",
  inputSchema: z.object({
    city: z.string().describe("The city to check"),
  }),
  run: async ({ city }) => getWeather(city),
});
```